Nkechi administers Claude Tag for her company. She worries that one stray click in admin settings could alter the GitHub setup for the whole organization. Separately, a team complains that a scheduled routine adds a new top-level message to their Slack channel on every run.

The Claude Code 2.1.269 release includes Claude Tag changes for both concerns. In admin settings, a confirmation dialog now appears before Connect all or Disconnect on a GitHub installation, to guard against accidental organization-wide changes. If Nkechi clicks either one by mistake, she meets the dialog first.

For scheduled routines in Slack channels, a routine run can now reply in an existing thread instead of always posting a new top-level channel message, so the team's routine output can go into a thread.